**Q: No phone that gets texts. Can I sign up for Claude with only an email address?**

No. To create and use a Claude account, you must have a phone number that can receive a verification code by text message. Anthropic requires phone verification for all new Claude users, and the step cannot be skipped, so an email address alone will not get you through signup. The number also has to come from one of Claude's supported locations, and landlines, VoIP numbers, Google Voice and app-created numbers are not accepted as substitutes.